A Claude Code plugin author writing hooks has two kinds of files to locate. Some ship with the plugin, like a formatting script, and live in the directory where the plugin is installed. Others, such as dependencies and saved state, need to remain after the plugin is updated, so they belong in the plugin's persistent data directory. Hooks reach the bundled files through `${CLAUDE_PLUGIN_ROOT}` and the update-surviving files through `${CLAUDE_PLUGIN_DATA}`.